Mateo is taking four law classes with four very different professors, and he wonders whether he must describe each one every time he practices for being called on in class. With the cold-call-prep skill in the Law Student plugin of anthropics/claude-for-legal, he does not, because the skill's first instruction is to load a saved file holding his class list, professors and learning style:

```
~/.claude/plugins/config/claude-for-legal/law-student/CLAUDE.md
```

The skill combines that file with whatever he supplies for the session: a case name, the case text, casebook pages or a reading list. The file tells Claude who is teaching and how Mateo likes to learn, while his own input tells it which reading is assigned. The professor matters because tone and focus vary from one professor to another.